After opening a tab at Claude's request in the Claude API's browser use tool, list every open tab, mark the fresh one `active: true`, and add one state change naming it:

```json
"state_changes": [{ "type": "tab_opened", "tab_id": "tab-3" }]
```

The fresh tab's `url` is the address it opened at, such as `about:blank`, even if it redirects afterward; subsequent results carry whatever URL is current then. This `browser_state` block goes in a `tool_result` with `"toolset_name": "browser"` and answers the `new_tab` member, whose call has an empty `input`.